**`mcpPersistentAlwaysAllowEnabled` and private-network sites in the built-in browser**

`mcpPersistentAlwaysAllowEnabled` affects how the built-in browser in Claude Desktop on third-party (3P) treats sites on an organization's private network. Claude Desktop asks the user before each action on such a site, with four exceptions: the user's **Allowed sites** list, **Allow for this session** in threads of a project with a project chat, certain Code session cases, and **Always allow** on the question in a Code session. Setting the key to `false` removes all four:

```json
{
  "builtinBrowserEnabled": true,
  "mcpPersistentAlwaysAllowEnabled": false
}
```